For `cache_creation_input_tokens`, the Claude API `usage` field counting tokens written to the prompt cache, a healthy conversation loop has a simple expected value: roughly the previous assistant output plus the newly appended input. The reason lies in how writes are billed. Only the delta past the highest cache hit is charged as a write, not the conversation as a whole, so the figure stays small relative to the accumulated history.